If a Claude Enterprise organization finds transcript content missing for a stretch when Anthropic's Compliance API was disabled, that is the expected behavior for local session transcripts. Capture of their content stops while the API is off. It starts again only at the moment the API is re-enabled, and whatever was missed in between is unrecoverable.